A data analyst at a museum runs a Python agent that reads catalogue files and describes each object. He needs the same fields every time for a spreadsheet, and so far he has been pulling them out of the agent's prose with regular expressions.

Structured outputs in the Claude Agent SDK fit this job: the feature gets typed JSON responses from the agent. The validated JSON is delivered in the `structured_output` field of the final `ResultMessage`, so his script can read that field and drop the pattern matching.

One limitation applies if he also wants live progress. Setting `include_partial_messages=True` turns on partial message streaming, in which the SDK yields `StreamEvent` messages containing raw API events. In that mode the JSON streams as a tool call's `input_json_delta` chunks, which are unvalidated. The spreadsheet rows should come from `ResultMessage.structured_output`, the only place that holds the validated result.